# Code review: a Rust report generator that streams from the Claude API

A pull request adds a job that asks Claude for a long report through the Rust SDK and logs the output token count. Nobody watches the text as it is generated. The submitted draft reads:

```rust
let mut stream = client.messages().create_stream(params).await?;
while let Some(_event) = stream.try_next().await? {}
let message = stream.final_message().await?;
println!("{} output tokens", message.usage.output_tokens);
```

**Comment 1: `accumulate()` is missing.** The job depends on the complete message, and the stream builds that message when `accumulate()` is called on the request. The call belongs between `create_stream(params)` and `.await`.

**Comment 2: the empty loop can go.** The draft drains events only to discard them. When the complete message is all that a program needs, it can call `final_message()` directly without iterating.

**Comment 3: the logging line is right.** The message returned by `final_message().await?` includes usage, so `message.usage.output_tokens` is the field to read for the output count.

**Comment 4: plan for errors during the stream.** If the API reports an error midway, the SDK surfaces it as `anthropic::StreamError::Event`. That error has a `kind()` method, and logging its result would help whoever investigates a failed run of this job.

The revised request code:

```rust
let mut stream = client.messages().create_stream(params).accumulate().await?;
let message = stream.final_message().await?;
println!("{} output tokens", message.usage.output_tokens);
```

A `try_next()` loop would come back only if the job later has to act on events as they arrive. In that design, `final_message()` is called after the loop finishes.